**Is there an Anthropic endpoint that gives me an org-wide overview of activity over, say, a whole month?**

Yes. Get Activity Summaries, one of the Claude API's organization Analytics endpoints, returns organization-wide activity summaries for a date range. You call it with a GET request:

```
GET /v1/organizations/analytics/summaries
```

It differs from the other Analytics endpoints in its time span. The endpoints for users, chat projects, connectors, plugins, skills and artifacts each report on a given day, while the summaries endpoint covers a range of dates and describes the organization as a whole. Each per-day entry in its response is an `AnalyticsSingleDayActivitySummary` object.